A technical lead at a marketing agency is sketching an automated reporting assistant on a whiteboard. Four questions are mixed together: how the assistant should behave, what software it needs, what counts as one job, and how the agency's app talks to it.

Claude Managed Agents, Anthropic's hosted runtime for stateful, tool-using agents, has one core concept for each question:

- **Agent**: the model, system prompt, tools, MCP servers and skills. This covers behavior.
- **Environment**: a configured container template with packages and network access. This covers software.
- **Session**: a running agent instance within an environment, performing a specific task and generating outputs. This is one job.
- **Events**: messages exchanged between the application and the agent, such as user turns, tool results and status updates. This is the conversation.

The lead can therefore put the report-writing instructions in the agent, `pandas` in the environment, and each reporting job in a session driven by events.